Getting the plugins in a Git repository to every member of a Team or Enterprise organization is not done by adding that repository as your own marketplace in Cowork. Organization-wide distribution belongs to a particular role and a particular place: the person must be an Owner, and the repository is synced from organization settings.